Trying prompts one by one is not the only way to find out whether Claude picks up a skill. If the skill is part of a Claude Code plugin, its trigger rate can be measured over a set of realistic prompts, and measured again each time you edit the description. The method has two pieces: an eval case whose grader (the check that scores a run) is `tool_used: Skill`, and the `claude plugin eval` command that runs the case.